**Caps on runner duration flags**

The `--*-min` flags of the Claude Code self-hosted runner, such as `--startup-timeout-min`, cap at 10080 minutes, which is 7 days. `--drain-grace-sec` caps at 604800 seconds, also 7 days, and `--drain-wait-sec` at 86400 seconds, or 24 hours. `--session-stop-grace-sec` and `--post-session-hook-timeout-sec` are uncapped. The maximums keep each timeout inside the runtime's 32-bit timer ceiling of roughly 24.85 days. The runner is the process that executes cloud sessions on your hosts in self-hosted environments, a public beta on Team and Enterprise plans.